Receiving an `agent.custom_tool_use` event from a Claude Managed Agents session is not enough reason to run the tool. Some calls must be confirmed before execution, and some must be left alone entirely, with no execution and no answer. For example, a client with a custom tool that runs tests confirms an `ask` call before starting them, and for a `deny` call it starts nothing and sends no result. The field on the event that separates these cases is `evaluated_permission`. Managed Agents sessions are reached under `client.beta()` in the Anthropic Java SDK.